The Next Steps block, one of the closing parts of the science lesson plan in Anthropic's `k12-lesson-differentiation` skill, can carry a flag about further support. The skill's science reference tells Claude to add it when the gap inferred for below-level students is wider than one within-band conceptual step. The flag states that Tier 2/3 support may be needed beyond lesson-level differentiation.